**Q: I'm new to this. The Claude Code chat panel in VS Code says `Not logged in · Please run /login`. Do I have to go and type that somewhere?**

When the chat panel of the Claude Code VS Code extension shows `Not logged in · Please run /login`, a sign-in screen should open automatically. Sign in on that screen.

Sometimes no screen opens. In that case, bring up the Command Palette, VS Code's searchable list of commands, with `Cmd+Shift+P` on Mac or `Ctrl+Shift+P` on Windows and Linux. Then run **Developer: Reload Window**, which is the fix for a missing sign-in screen after this message.